**We have web handlers, queue consumers and cron jobs that all call Claude. How should I structure OpenTelemetry tracing so I can tell which job caused which API call?**

Give every unit of work one span of your own, and call the Claude SDK inside it. That means a span per request handler, per queue message and per cron run, with a name such as `handle_ticket`.

The SDK's CLIENT spans then nest under your span. The SDK also sends a `traceparent` header with each request, so if you've registered a telemetry destination in the Console, the Claude API's SERVER spans attach beneath the SDK's. Both sets land under the operation that caused them. API spans are available on the Claude API only, and both kinds are in beta.